Asked what counts as important regulatory news, a product counsel at a software company can only say that it depends. He finds concrete cases easier to judge than definitions.

The `/regulatory-legal:cold-start-interview` skill, part of the regulatory-legal plugin in Anthropic's claude-for-legal repository, builds its materiality threshold (the filter for alerts) from examples. For each of eight types, Claude asks whether he wants to know immediately, in a weekly digest, or not at all:

1. A final rule from one of his regulators
2. A proposed rule (NPRM) with the comment period open
3. An enforcement action against a company in his sector
4. An enforcement action outside his sector for something his company does
5. A commissioner's speech signaling priorities
6. An agency blog post
7. A settlement with no admission of wrongdoing
8. New guidance that is sub-regulatory and not binding